**Internal help desk thread: "My Claude key died and I can't make a new one"**

**Ticket opened by Bea:** My evaluation script has called the Claude API all week. Since this morning every request returns a 401 `authentication_error`. Please switch my key back on. I never got a warning.

**Reply from Sam (organization admin):** I looked at the API keys table in the Claude Console, which lists the expiration of each Developer API key (the secret your script sends with its requests). Yours was a 7-day key, and it expired overnight. Expiry produces exactly that 401. Reactivation isn't available: an expired key can only be deleted, and access comes back with a new key. As for the warning, Anthropic emails the key's creator ahead of time when a key lasts at least 3 days, so search the inbox of the account that created it.

**Bea:** Found the email. New problem: **Create key** is disabled for me.

**Sam:** That case always goes to an organization admin, who can change your role, alter the key creation settings, or issue a service account key for the workload. Here the cause is a setting. The Console's Security page has two switches. **Allow creating new API keys** covers the entire organization, and **Allow creating new API keys in default workspace** touches only keys scoped to the default workspace. We had the first one off, and I've turned it back on.

**Bea:** It works now. Which expiration should I pick?

**Sam:** Decide before creating the key, since it can't be edited afterward. Choose among 3 hours, 1 day, 7 days and 30 days, or set a custom date and time; an organization's maximum expiration policy would cap both. For automated reminders, the Admin API returns `expires_at` on List API Keys and Retrieve API Key.